**Missing turns in a multi-agent Managed Agents trace**

If a trace of a multi-agent Claude Managed Agents session seems to lack a turn, it may live in a different trace. No request triggers a turn that begins in response to another thread's reply, so the Claude API has no parent to attach it to and opens a new trace for it. Calls in the other direction stay together: when one turn calls an agent on another thread, that agent's turn is nested under the caller. Querying the backend by `anthropic.session.id` brings the separate traces back together. A thread is one agent's conversation, and this tracing is beta.